No existing Terraform in the project? Then the recommended way to manage Claude Managed Agents resources doesn't involve adding it. Anthropic does publish a Terraform provider that can manage these resources, though it is still in beta and breaking changes are expected. For a project without Terraform, the recommended tool is found in the Anthropic CLI instead, as the command `ant apply`.